**Briefing: planning for dropouts, nonadherence and missing data**

Participants who leave a trial, switch arms or skip doses come up at three points in the statistical part of FDA-Clinical-Protocol-Template.md, the protocol template used by the clinical-trial-protocol skill in Anthropic's anthropics/healthcare repository.

**At sizing (Section 9.2).** The protocol must specify the anticipated impact on study power of dropout rates, withdrawal, cross-over to other study arms and missing data. The same list of requirements includes the method for adjusting the sample size calculations for planned interim analyses, if there are any, with a pointer to Section 9.4.6, Planned Interim Analyses.

**At dataset definition (Section 9.3).** The suggested datasets differ in how they treat incomplete participation. The Intention-to-Treat (ITT) Analysis Dataset consists of all randomized participants. A Modified Intention-to-Treat Analysis Dataset might be, in the template's example, those who took at least one dose of study intervention and/or have some particular amount of follow-up outcome data. The Per-Protocol Analysis Dataset narrows the full analysis (ITT) set to participants whose compliance with the protocol was sufficient for their data to be likely to represent the effects of study intervention according to the underlying scientific model. As an illustration, the template offers "participants who took at least 80% of study intervention for 80% of the days within the maintenance period".

**At analysis (Section 9.4.2).** Each primary endpoint needs a description of how missing data will be handled, for example which imputation technique will be used, if any, and why. The approach to outliers, nonadherence and participants lost to follow-up belongs here too. Where a trial has several primary endpoints, or analyzes one endpoint more than once, the protocol states the statistical adjustment used for Type I error criteria or gives reasons for considering it unnecessary.